# How to Build an XML-Tagged Claude Prompt in Python

This how-to is for a Python app that sends prompts to Claude on Claude Platform. It uses XML tags, which are angle-bracket labels that tell Claude what each part of a prompt is. The example app belongs to an online shop and asks for a summary of a revised returns policy.

**Step 1: List the parts.** The shop's prompt has three: the instructions, the old policy and the new policy.

**Step 2: Give each part a pair of tags.** Put the opening tag, such as `<old_policy>`, in front of the part. Put the closing tag, `</old_policy>`, after it, with a slash ahead of the name. The pair marks the start and end of that part for Claude.

**Step 3: Tag the instructions too.** Surrounding them with `<instructions>` and `</instructions>` sets your request apart from the documents Claude should read.

**Step 4: Type the tags into the prompt string.** Tags are plain text, so they go straight into an f-string in your code:

```python
prompt = f"""<instructions>
Summarize the new text of our returns policy in two sentences
for the help center. The old text is there for background.
</instructions>

<old_policy>
{old_policy}
</old_policy>

<new_policy>
{new_policy}
</new_policy>"""
```

**Step 5: Fill in the documents.** The names in curly braces are placeholders. Before the prompt is sent, the app replaces `{old_policy}` and `{new_policy}` with the text of the two policies, while the angle-bracket tags stay in the prompt for Claude to read.

With these tags in place, Claude summarizes only the new policy:

```text
You can return most items within 45 days of purchase, and refunds go
back to your original payment method. Opened electronics can't be
returned.
```